**What did the overnight run cost before it stopped?**

Priya, who runs finance operations at a logistics startup, finds that a supplier-research agent stopped overnight. She wants its state and spend without rerunning anything.

The agent runs on Claude Managed Agents (beta header `managed-agents-2026-04-01`) with a session budget, a spend cap set at creation. Reaching the cap pauses the session with stop reason `budget_reached`. Retrieve it with the Python SDK (`anthropic>=0.121.0`):

```python
import anthropic

client = anthropic.Anthropic()
BETAS = ["managed-agents-2026-04-01"]

# session is the object returned by sessions.create
paused = client.beta.sessions.retrieve(session.id, betas=BETAS)
print(paused.status)  # idle
print(paused.usage.list_cost.amount, paused.budget.max_list_cost.amount)
print(paused.usage.input_tokens, paused.usage.output_tokens)
print(paused.usage.active_seconds)
```

Both amounts are integer strings in cents, at public list prices. A Claude Cookbook example showed $0.12 spent against a $0.10 cap. Such an overshoot happens because the cap is enforced between model requests, so the request that crosses the line finishes first.